**`ending_date` on Get Plugin Usage**

`ending_date` sets the exclusive end of a date range on the Claude API endpoint `GET /v1/organizations/analytics/plugins`. It is a UTC date in YYYY-MM-DD format and is valid only together with `starting_date`. It can be at most today and at most 366 days after `starting_date`. If omitted, it defaults to today; that default is resolved once, when the first page is served, and reused for the remaining pages.

```
GET /v1/organizations/analytics/plugins?starting_date=2026-02-01&ending_date=2026-03-01
```